The Claude apps for desktop and mobile are available to every plan type Anthropic offers: Free, Pro, Max, Ultra, Team, and Enterprise. A paid subscription is not required to use them. The apps do not give every plan the same feature set, however, because some features are only available to paid plans.